**Capturing the current browser viewport**

Capturing what the browser viewport currently shows is a single tool call in the browser toolset of the Claude Messages API. The capture is taken from the tab given in the optional `tab_id` field, or from the active tab if that field is left out. The tool is called `screenshot`, and `BrowserScreenshotInput` is the type of its input.

```
BrowserScreenshotInput object
  Capture the current browser viewport.
  tab_id: optional string or null
```